A customer with recorded eligibility and a marked user profile, whose requests still run through their old Claude workspace, shouldn't yet be told that zero data retention (ZDR) applies. All four conditions have to be met: access on, eligibility recorded, profile marked, traffic moved to the ZDR workspace. As for order, once access is confirmed you mark the eligible customer, and only then shift their requests over.